**No restart after settings edits, and checks for mistakes**

Restarting Claude Code after changing a settings file became unnecessary in version 1.0.90, when such changes started applying at once. Two later releases of Anthropic's coding tool added checks on what users type. A permission rule's syntax is validated, with suggested corrections, by `/doctor` as of 1.0.97. A model name supplied by the user is validated by `/model` as of 1.0.111.